The configuration file for a veterinary appointment-reminder service holds the model reference as a long string beginning with `arn:aws:bedrock`. A new developer has started on a helper function that cuts off everything up to the last slash before each call to Claude on Amazon Bedrock.

The helper can be dropped. Claude models on the `bedrock-runtime` endpoint are normally called with an inference profile ID, which is a routing prefix, a period and the base model ID, such as `us.anthropic.claude-opus-5-5` for Claude Opus 5.5. Bedrock also accepts that profile's full ARN in place of the ID, in this form:

```text
arn:aws:bedrock:{region}:{account-id}:inference-profile/{inference-profile-id}
```

The three placeholders take the AWS region, the account ID and the complete inference profile ID. The last part keeps its prefix, so for this service it reads `inference-profile/us.anthropic.claude-opus-5-5`.